Two scheduled jobs at an accounting startup edit the same month-end checklist, stored as a memory in a Claude API memory store. Occasionally the second job overwrites what the first one just wrote.

The beta Update a Memory endpoint offers an optional `precondition` body parameter for this case. It states a condition that the memory has to meet before the update is applied. When the condition fails, the request fails with HTTP status 409. Without `precondition`, the update is unconditional, which is how the two jobs have been overwriting each other.

```json
{
  "content": "1. Reconcile bank feeds\n2. Post accruals",
  "precondition": {
    "type": "content_sha256",
    "content_sha256": "<hash from the earlier read>"
  }
}
```

Each job now sends the hash it saw when it read the checklist. On a 409, the developer's code reads the memory again and rebuilds its edit.